**Q: Pro plan. I still have usage credits left but I've reached my spend limit. Can I fix that from the Claude Code terminal?**

Yes. On Pro, Max, and Ultra plans, when you reach your spend limit with usage credits remaining, run this in the terminal:

```text
/rate-limit-options
```

It lets you raise the limit or remove it. Usage credits are what let you keep working past your plan's usage limit, and the spend limit is the monthly figure that your usage-credit spend is measured against. The server can reject the change, a case covered by the error `Could not update your spend limit`.